**Why do Anthropic's Go samples for Managed Agents disable both web tools? Seems like they're crippling the agent.**

Off is the intended starting point. The Go examples for Claude Managed Agents create agents with `web_fetch` and `web_search` both switched off, and you should set `enabled` to true on either one only when the job, as described, needs the web. A task defined as looking things up online qualifies. A general-purpose assistant or an open-ended job does not, even though it might someday find the web handy; such an agent keeps both tools off. If you build an agent like that for someone else, leave the tools disabled and tell them how to switch them on. In Go the switch is each tool's `Enabled` field, set with `anthropic.Bool(...)`.